A laundromat chain's engineer sketches a two-step design: launch the coding agent right away, then have a background job attach a dollar ceiling once a manager replies with a figure.

The second step can't work on Claude Managed Agents (beta). A session, meaning one run of an existing agent in an existing environment, that was created without a budget cannot be given one later. The ceiling has to be known first and sent with the creation call. With the Anthropic Rust SDK, the engineer waits for the manager's number, converts it to cents, and only then starts the session:

```rust
let cap = BetaMonetaryAmount::builder().amount("1000").currency(BetaCurrency::Usd).build(); // $10.00
let params = SessionCreateParams::builder()
    .agent(&agent_id)
    .environment_id(&environment_id)
    .build()
    .budget(BetaManagedAgentsBudget::limit(cap));
let session = client.beta().sessions().create(params).await?;
```

Sending `"10"` here would set the cap at ten cents.